**Q: My Claude Code transcript has a line about selected lines from a file I had open in WebStorm. Is it sending that every time? And can I keep `.env` out of it?**

Yes. While the Claude Code CLI is connected to a JetBrains IDE, each prompt you send includes your current editor selection and the path of the active file as context. The transcript marks this with a line of the form `⧉ Selected N lines from <file>`.

To exclude a sensitive file such as `.env`, add a `Read` deny rule for its path. Claude Code applies that rule to the selected text and to the open-file notice, but only on a best-effort basis, so it is not a guarantee.